Organizations keep attestations for their security controls on the Security posture page, and those attestations get recorded, changed, saved again, and cleared over time, or end automatically. A log of such changes is available from Anthropic's Compliance API, and a security information and event management (SIEM) system can take it in. The log entries are activities in the Activity Feed, known as Security posture events. Some changes never get an entry, so a quiet feed does not show that every attestation stayed the same.